Claude Code accepts every frontmatter field that it defines for a skill's `SKILL.md` file, the instruction file whose frontmatter holds the skill's settings. This holds for Claude Code skills at any level, plugin skills included, so fields such as `argument-hint`, `disable-model-invocation`, `context` and `hooks` are all usable there. The rule is narrower once a skill leaves Claude Code: outside it, only the fields in the Agent Skills spec, the open standard that Claude Code skills follow, are allowed.